Upgrading Go code from v1 to v2 of the Claude API SDK (API version `2026-10-21`) breaks references to single-member enums on required fields. On the reading side, a string takes the place of the constant:

```go
switch event.Type {
case "agent.message":
}
```

On the writing side, the field is left out and the SDK marshals the only allowed value itself. A beta text block therefore becomes `anthropic.BetaManagedAgentsTextBlockParam{Text: "Hello Claude!"}`, with no mention of the removed type `BetaManagedAgentsTextBlockType` or its constant `BetaManagedAgentsTextBlockTypeText`.